**When I create a Message Batch, does the 200 response contain Claude's answers?**

No. A successful call to `POST /v1/messages/batches` on the Claude API returns a JSON object that describes the batch itself. It contains:

- `type`, which is `"message_batch"`, and an `id` such as `msgbatch_013Zva2CMHLNnXjNJJKqJ2EF`
- the timestamps `created_at`, `expires_at`, `ended_at`, `archived_at` and `cancel_initiated_at`
- `processing_status`, for example `"in_progress"`
- `request_counts`, with tallies for `canceled`, `errored`, `expired`, `processing` and `succeeded`
- `results_url`

The answers come later, in a `.jsonl` file at `results_url`, which is specified only once processing ends. The fields `ended_at`, `archived_at`, `cancel_initiated_at` and `results_url` can each be null, so your parser should allow for that.